City bus operators publish timetables as PDFs and route maps as images on their websites. A commuter app feeds these to Claude to answer questions about connections. Its backend includes a worker that downloads every file, converts it to base64 text and stuffs the result into the request body.

The worker could be retired after February 27, 2025, when Anthropic added URL source blocks for images and PDFs in the Messages API. A URL source block references the file directly through its web address, so base64 encoding was no longer necessary. For the commuter app, a request could point at the timetable PDF's URL and the route map's URL and skip the download-and-encode step. The release named two file kinds for URL source blocks, images and PDFs, which matched what the operators published.